Several account managers at an advertising agency have asked for the same integration with Claude. Their administrator, Tomás, has decided to say yes, and he wonders whether he must switch the tool on and then answer each person one by one.

A single call does both. In the Claude platform's beta Connector Requests API, a Connector Request holds an organization's asks for one directory connector, and the Approve Connector Request endpoint resolves it:

```
POST /v1/organizations/connector_requests/{directory_connector_id}/approve
```

Approving has two effects. It enables the directory connector for the organization, and it approves every member waiting on it. Tomás puts the connector's `directory_connector_id` in the path and sends the POST once. He should keep the scope in mind: the connector is enabled for the organization, and the approval covers all waiting members together.